**Q: What's the "API primer" at platform.claude.com, and who is it for?**

Its full name is "API primer for Claude ingestion", and its intended reader is Claude itself. The primer is a concise API guide meant to be ingested by Claude, that is, given to the model as material to read. You will find it at https://platform.claude.com/docs/en/claude_api_primer. Reach for it when you want Claude to have a short guide to the Claude API in front of it. It is one of two Claude Platform resources for AI ingestion; the other is llms.txt at https://platform.claude.com/llms.txt, an LLM-optimized documentation index.